A community radio station's show-prep tool runs on `claude-sonnet-5-5` today, and the developer is testing `claude-opus-5-6` for longer documentary research. He wants old search results removed as sessions grow, and he wonders whether switching models means building that twice.

One setup covers both. Context editing, the beta Claude API feature that selectively clears content from a growing conversation, is available on all supported Claude models. Each edit is an object in the `edits` array of the `context_management` parameter. In Python the request goes through `client.beta.messages.create(...)` and carries the beta name in `betas`:

```python
response = client.beta.messages.create(
    model="claude-sonnet-5-5",
    max_tokens=4096,
    messages=[{"role": "user", "content": "Research the history of pirate radio"}],
    tools=[{"type": "web_search_20250305", "name": "web_search"}],
    betas=["context-management-2025-06-27"],
    context_management={"edits": [{"type": "clear_tool_uses_20250919"}]},
)
```

Changing `model` to `claude-opus-5-6` leaves `betas` and `context_management` exactly as written.